Downloading a screenshot or PDF that was part of a Cowork or Claude Code session is not possible from its transcript in Anthropic's Compliance API, because raw file bytes are never included. Whether a marker stands in for the block depends on where the session ran. Remote (cloud) transcripts drop non-text blocks entirely. Local transcripts, from users' machines, leave a stand-in whose `truncated` value is `true`: a placeholder `text` block such as `[image content not shown]`.